**Q: We can't fund the entire measured latency search for our Claude API workload, and it'll run overnight unattended. Is a partial version allowed, and will it stall waiting for me?**

A partial version is fine. The budget for measuring, set in dollars and time, can cover the whole plan or a smaller plan that states what it leaves out. Once approved, the plan comes back for approval only if it outgrows what was agreed, and in that case it shows what still fits and what would be dropped. It won't stall overnight. With nobody available to approve, the plan is cut to fit the approved budget, and the report says that this was done.